When a company that serves Claude through Amazon Bedrock starts using another Region, its customers without Enterprise Frontier Safeguards (EFS) need the account prepared there before the company serves them Claude Opus 5.6 or Claude Fable models. The preparation is setting the retention mode to `aws_review`, once per Region. The company replaces `us-east-1` below with each Region that it uses, and the AWS CLI command that does the work is `aws bedrock put-account-data-retention`:

```bash
aws bedrock put-account-data-retention --mode aws_review --region us-east-1
```